Where does the worker go when each Claude Managed Agents (beta) session has its own self-hosted sandbox and the agent calls tools implemented in your code? It goes inside the sandbox, and the prebuilt worker to run there is the SDK worker. That placement is how custom tools are served in the sandbox-per-session pattern, given that the `ant` CLI worker cannot register them.